Input validation in the Anthropic TypeScript SDK's beta browser toolset (`browser_toolset_20260801`) is minimal. The SDK makes only two checks: that the `url` given to `navigate` is a string, and that the `paths` and `document_ids` given to `file_upload` are lists of strings. Everything else falls to the driver, your subclass of `BetaAbstractBrowserToolset20260801`. It throws `ToolError` when a field is missing or malformed, and also when the `duration` of a `wait` or `hold_key` call is longer than it supports.